`tiktoken`, OpenAI's tokenizer, undercounts Claude tokens. On typical text the shortfall is about 15-20%, and on code or non-English input it is much larger. The size of the error therefore depends on what kind of content is being measured. Accurate figures come from the Claude API's `count_tokens` endpoint, given the model ID that inference will use.